**We want Claude Tag to know a company-wide naming convention in every Slack channel. Can I teach it from our private leads channel?**

Not from a private channel. Knowledge shared across channels lives in workspace notes, which suit things like organization-wide conventions and which Claude reads in every channel in the workspace. Claude can save workspace notes only from a public channel.

A private channel reads those notes but can't add to them. Anything Claude saves in your leads channel goes to that channel's own notes. Give Claude the convention in a public channel, and once it is saved as a workspace note, Claude reads it everywhere, your private channel included.